The head of a customer support team has several pages of escalation procedures to hand to Claude. He has been trying to cram them into a brief summary, believing that Claude must read everything just to decide whether the procedures apply.

Skills in Claude avoid that through progressive disclosure, a system that reveals detail in levels. The metadata in skill.md, which includes the required `name` and `description` fields, is the first level. It gives Claude just enough information to know when the skill should be used without loading all of its content. The markdown body of skill.md is the second level, which Claude accesses if needed after reading the metadata. His summary belongs in the metadata and the full procedures in the body. Skills need code execution enabled and are available on Free, Pro, Max, Ultra, Team, and Enterprise plans.